**Change-approval checklist: editing the plugins on a Claude Tag Bundle**

Run through these items before approving any update to a Bundle's plugins through the Claude Tag API, which is in beta and open only to Claude Enterprise organizations. A Bundle gives Claude tools in the Slack channels and workspaces it's attached to, and the plugins it loads are recorded as one list of IDs.

1. **Does the request carry the complete list?** An update replaces the Bundle's entire list; it doesn't add or drop a single entry. An addition is the current list plus one ID, and a removal is the current list minus one.

2. **Was the list read just before sending?** Any plugin absent from the request is removed. If a colleague added a plugin in claude.ai after the read, the update removes it. An empty list removes every plugin, so confirm that an empty list is intended.

3. **Has someone reviewed what each new plugin runs?** Plugins bring components such as skills, hooks, and MCP servers into Claude's sessions. The hooks and MCP servers of an added plugin run in the sessions that use the Bundle, so approving the plugin means approving code execution.

4. **Can the affected teams tolerate an interruption now?** An update can end a running session in a channel that uses the Bundle and start a new session in its place.

5. **Could each removal be reversed?** The API refuses any plugin that fails the conditions for adding plugins, and some removed plugins can't be added back through it, for example one limited to a group of members. An organization with restricted changes might be unable to add back any plugin it removes.